Catching vulnerabilities before anything reaches production is the job that a Claude Marketplace listing assigns to one kind of agent in its AI coding platform. Every change gets checked, the listing says, and fixes are suggested ahead of production. The agents that do this are called review agents, and they are part of Grok Build.